**Q: gsc-api-bounded-pagination: that's just for setting rowLimit and startRow, right?**

That is only part of it. The `gsc-api-bounded-pagination` skill belongs to the GSC (Search Console) Optimizer - Automations.app plugin in the Claude marketplace, a bundle of Google Search Console skills. According to the listing, the skill plans a reproducible daily Search Analytics extraction. Pagination with `rowLimit` and `startRow` is one element of that plan, which also includes a request budget and boundaries for retries and for deduplication. Paginated query results are one of the uses the listing names for the skill, so it does fit a paging problem, but what it plans is the daily extraction as a whole.